To get a fresh credential for the tunnel client of a Claude Enterprise MCP tunnel, ask an Owner or Primary Owner. That person goes to https://claude.ai/admin-settings/tunnels, which is **Organization settings > Tunnels** in claude.ai, opens the tunnel, and creates the token under **Connect tokens**. Because two tokens can't share a name, putting the date in the name gives the replacement a distinct one.